**What resending a resumption token costs**

Imagine a stream that continues a Claude turn, prints some fresh text, and then fails. That fresh text should come off the screen, since the next attempt that the API serves writes new output. The next attempt is also charged if the API serves it, and server tools may execute once more. These effects apply to every served retry of a resuming request in Claude Platform's Resumable Messages beta.